Every Friday a grant-writing assistant ships a deploy with small wording tweaks to its prompt template, and applicants who come back to half-finished drafts hit trouble. On resume, the service renders the system prompt from the new template and rebuilds messages from ORM objects.

Both steps are risks on Claude Opus 5.5, which has preserved thinking. A `thinking` block's `signature` records the system prompt, tools and messages that preceded it, and the Claude API recomputes that record from the request and requires a match. A restart, resume, deploy or new template version that re-renders the system prompt or opening message breaks it. A replay rebuilt from database or ORM objects can break it too, since differences such as interior whitespace, `tool_use.input` values or tool-result text all count.

The service should replay the stored wire JSON and resend the system prompt that the conversation originally used.